An upgrade to the latest Haiku model on Claude Platform is an upgrade to version 5.5, not 5.6, which is the number carried by Claude Opus 5.6 and Claude Sonnet 5.6. Someone moving a Claude API integration to this model from a previous Claude version has a document devoted to that change: the Claude Haiku 5.5 migration guide. For performance comparisons with the other Claude models, Anthropic directs readers to the Models overview.